**Putting a user in a workspace and seeing who belongs to it**

A user who has been added to a workspace is a member of it, and the path `/v1/organizations/workspaces/{workspace_id}/members` handles that group. A GET there shows the membership as a `BetaWorkspaceMembersPage`, while a POST brings in a user and answers with a `BetaWorkspaceMember`. With the Anthropic TypeScript SDK, pass the workspace ID to the beta methods `list` and `add` on `client.beta.organization.workspaces.members`; the method that brings in a user is named `add`, not `create`.

```ts
// GET: who is in the workspace
client.beta.organization.workspaces.members.list(workspaceID, { ...params })
// POST: bring a user in
client.beta.organization.workspaces.members.add(workspaceID, { ...params })
```